Screenshots make up most of what a website-testing agent sees: it captures each page through a tool and asks Claude Haiku 4.5 to spot broken layouts. The developer wonders whether the model's sense of remaining space covers only text, and whether she must track the pictures separately for it. She does not have to. Claude Haiku 4.5 has context awareness, in which the Claude API automatically tells the model its total context window (200k tokens) and, after each tool call, how much has been used and how much remains. Those budgets include image tokens, so the screenshots are part of the numbers the model receives. Claude Sonnet 4.5 is the only other model with context awareness, and its budgets count images the same way. That model is retired on Anthropic-operated platforms; partner-operated platforms decide their own retirement dates.